**Q: I'm fairly new to git. Am I right that worktrees let me have several branches checked out at once while sharing one repository's data?**

A: That's right, and it matches the illustration in "The Claude Code guide for startups" (August 20, 2026), under its rule "Build for rebuilding." The guide shows one repository with one object store and three checkouts that you can work in simultaneously, each on its own branch. A linked worktree is an ordinary directory with its own checked-out branch. In the guide's example the repository is named `acme-web`, and all three checkouts share the single `.git` object store inside it.